Setup has finished on a sawmill's server, and the developer wants proof that the newly written certificate files belong together before Claude's lumber-inventory traffic depends on them. Replacing a setup-created certificate authority (CA) on a Claude Enterprise MCP tunnel has that test built in. The "Serve the new certificate" step begins by checking that the stored CA signed the stored server certificate. On Docker Compose, from the deployment directory:

```bash
sudo openssl verify -no-CApath -no-CAstore -CAfile data/ca.crt data/tls.crt
```

On Helm, the same `openssl verify` check runs against `ca.crt` and `tls.crt` read from the `mcp-tunnel` Secret. Continue only if the check prints `OK`. With any other result, revoke nothing: when a CA is revoked, requests fail immediately on any install that still uses it.